Thirty percent of managerial roles were contributing code again after the shift to code written by Claude reshaped one company's development team. A quote from that company credits AI productivity gains with returning its most senior engineers to building code rather than only reviewing it. Both points appear in Anthropic's case study on Mercado Libre, the Latin American e-commerce and financial technology company that adopted Claude Code.